**Which runtime Claude is told to use in the Email Agent demo**

Two toolchains appear in the README of Anthropic's Email Agent demo, which is part of the `claude-agent-sdk-demos` repository on GitHub. The prerequisites allow Node.js 18+ as an alternative runtime, and `npm install` and `npm run dev` are listed as alternative commands. Claude's project instructions are narrower than those setup steps. The file `email-agent/CLAUDE.md` settles the choice with the words "always use bun in this project", so the tool that Claude is directed to use there is Bun.